Each night, a script at a translation agency looks in `/mnt/session/outputs` for finished documents and reports that the folder is missing. The translating agent runs on the agency's own hardware and insists the files are done.

The files exist, just elsewhere. In Claude Managed Agents (beta), `/mnt/session/outputs` belongs to Anthropic's cloud sandboxes, where the session's system prompt directs the agent to copy final deliverables into it. A self-hosted sandbox has no such directory, and its system prompt omits that instruction.

On a self-hosted environment, deliverables remain wherever the agent wrote them, typically under the worker's working directory. The worker, which is the process running the agent's tools, does not upload them either. The agency should look under the working directory. For a predictable location, it can put the full path of a directory that the worker's file tools can write to in the agent's system prompt.